**Q: `mcpdo servers/list` shows my server, so that means I'm connected to it, right?**

Not necessarily. In `mcpdo`, the experimental MCP client from `@modelcontextprotocol/inspector`, `servers/list` and `servers/show <name>` read catalog entries from disk. They tell you what you could connect. The `connections/*` commands show what the background daemon, `mcpdod`, currently holds:

```bash
mcpdo servers/list             # entries in the catalog file
mcpdo servers/show my-server   # one entry, read from disk
mcpdo connections/list         # what's open right now
```

If your server appears in the first list and is missing from `connections/list`, open it with `mcpdo connect my-server`.